**Announcing that an MCP server has skills**

To tell Claude that it serves skills, an MCP server lists `"2026-07-28"` in `supportedVersions` and puts two members in `capabilities`: an empty `resources` object, and an `extensions` object with the key `io.modelcontextprotocol/skills` set to an empty object.

```json
{"supportedVersions": ["2026-07-28"], "capabilities": {"resources": {}, "extensions": {"io.modelcontextprotocol/skills": {}}}}
```

These are additions, not a whole message. They sit beside the other members of the server's `server/discover` response.